# Helper scripts for Claude Models on Google Cloud (Anthropic managed)

A helper script is an executable that prints a Google access token. Claude Desktop on 3P (19.9903.0 or later) can use one to authenticate to Claude Models on Google Cloud (Anthropic managed), the Claude API operated by Anthropic and billed through Google Cloud. The method fits organizations whose own tooling already obtains Google access tokens.

A short example for macOS or Linux delegates the work to the gcloud CLI:

```bash
#!/bin/bash
exec gcloud auth application-default print-access-token
```

Two conditions apply to this script. It prints a token only for a user who has signed in with the gcloud CLI. The printed token also holds every Google Cloud permission that the user has, so don't deploy this script if your users run Code sessions over SSH.

The executable must be installed on each device. In the in-app configuration window, opened from **Developer > Configure Third-Party Inference…**, set **Credential kind** to **Helper script** and enter the script's absolute path. Unlike the other methods, this one needs no entries under **Models**, because Claude Desktop finds the models.

The **Test connection** button works for helper scripts, as it does for gcloud sign-in and credentials files. Run it first, and click **Apply Changes** and **Save & Restart** when it passes.

A tested configuration can then reach other devices. Open the configuration window again, click **Export**, and deploy the resulting file with MDM. Organizations that use a bootstrap server should plan for user consent: the helper script path is a key that requires it, as are the project ID, the workspace ID, the OAuth client ID and the credentials file path.